Omar, who runs infrastructure for a small game studio, has just placed the key for Claude Code's self-hosted Agent Proxy in its Kubernetes Secret. The pod has started, and he isn't sure whether he is finished or what to look at next.

Three checks come once the key is in place. First, he reads the license and beta notices in the log of the pod's first start. Second, he runs the Agent Proxy's health checks. Third, he runs the listener checks from the steps for starting and checking the Agent Proxy; the listener is what runners connect to, on port 8443 in the example Deployment.

Setup isn't complete at that point. The last step is to point his runners, which run his team's sessions, at the proxy.